Someone with an etoro account who wants to explore markets by talking to Claude can connect the account through the official etoro connector. That connector appears on the Claude marketplace under the name etoro, with an "Add to Claude" link, and its tagline reads "Where Our Collective Intelligence Meets Your Claude."